**Q: Say I want Claude to put a docstring at the very top of a Python module. There's no earlier text to anchor on, so how does the text editor tool handle that?**

The `insert` command with `insert_line` set to 0 does this. In Claude's text editor tool (`str_replace_based_edit_tool`), `insert` adds text at a specific location using four parameters: `command` (must be `insert`), `path`, `insert_line` and `insert_text`. `insert_line` names the line after which the new text goes, and 0 stands for the beginning of the file.

```json
{
  "command": "insert",
  "path": "primes.py",
  "insert_line": 0,
  "insert_text": "\"\"\"Module for working with prime numbers.\"\"\"\n"
}
```

For positions further down a file, prepend line numbers to your `view` results. They are essential for Claude to use `insert_line` precisely.